**Q: I learned to always open the Managed Agents event stream first and then send the user's message. I did that with the reference custom tool loop and it exited immediately. Why?**

The order is reversed for that loop. With the reference custom tool loop for Claude Managed Agents (beta, TypeScript SDK), send the `user.message` event before you start the loop. On start, the loop reads the session history and ends at once if the last turn there is over. Starting it before sending can leave it looking at a finished previous turn.

The habit you learned is correct for the simple streaming loop, the one that iterates over `client.beta.sessions.events.stream(session.id)`. For that loop you open the stream and then send the `user.message`. For the reference loop you send the `user.message` and then start the loop.